Years of how-to notes at a landscaping company were turned into Claude skills by renaming each note `SKILL.md` and dropping it into a folder. The notes open with an ordinary heading, and the plugin upload comes back `400`.

The Claude Enterprise Plugins API requires every `SKILL.md` in an upload to have valid YAML frontmatter, the metadata block at the top of the file, with both a `name` and a `description`. Neither value may contain XML tags such as `<example>`. The rule covers skills in `skills/` and skills in any path that the manifest, `.claude-plugin/plugin.json`, lists under `skills`, so moving the notes to a custom listed folder does not avoid it. Each converted note needs a header like this:

```markdown
---
name: irrigation-winterizing
description: Steps for draining and shutting down a sprinkler system before frost.
---
```